**Q: Who administers Claude's MCP tunnels, and where?**

Organization admins manage them in the Claude Console, where MCP tunnels appears as an item under Manage. The MCP tunnel page in the Console shows the tunnel's domain.

MCP tunnels are the feature that connects Claude to MCP servers inside a private network without opening inbound ports or exposing services to the public internet. Anthropic announced them on May 19, 2026, as a research preview for API accounts, and an organization needs to request access to that preview.